**Q: I'd assumed the agent shown on a Managed Agents session is a live pointer to whatever the agent definition looks like right now. Is that what I'm reading back?**

No, it is a snapshot. In the beta Managed Agents Sessions API on the Claude platform, a session's agent is a `BetaManagedAgentsSessionAgent` object: the resolved `agent` definition for that `session`, captured at the time the session was created.

A separate object, `BetaManagedAgentsSessionAgentUpdate`, handles changes to the agent's configuration mid-session, and it is narrow. Only `tools` and `mcp_servers` are updatable through it, and each array you provide fully replaces the previous value.